Jira, Salesforce, Zendesk, Google Drive and Databricks appear together as sync integration targets in one Claude marketplace plugin description, which adds that syncing also reaches the rest of a user's stack. The same description states that the offering is "all backed by enterprise governance." The product it credits with these integrations is Airtable, and the claim comes from the Airtable plugin's listing on claude.com.